**How do I quiet down the MCP tunnel proxy's logs? And would that touch our forward proxy's logging too?**

Use the `log_level` field of `mcp-proxy` in the Claude Enterprise MCP tunnel stack. It accepts four values: `debug`, `info`, `warn` and `error`. The default is `info`, so try `warn` or `error`:

```yaml
log_level: error
```

Set it under `gateway.config` in `values.yaml` on Helm, or in `config/mcp-proxy.yaml` on Docker Compose, and apply the change if the install is running.

As for your second question, no. `log_level`, like `routes` and the `upstream` fields, configures `mcp-proxy` and not a forward proxy.